A marketing agency equips its Claude agents with custom skills, one per client, which an agent definition references by `skill_id`. The developer tracks them in a hand-edited spreadsheet that has drifted from what really exists, and wants an admin page that adds, shows and removes them directly.

The Claude Skills API provides the four operations that page needs:

| Admin action | Request | Operation |
| --- | --- | --- |
| Add one for a new client | `POST /v1/skills` | CreateSkill |
| Show all of them | `GET /v1/skills` | ListSkills |
| Open one for details | `GET /v1/skills/{skill_id}` | GetSkill |
| Remove one | `DELETE /v1/skills/{skill_id}` | DeleteSkill |

Building the overview from ListSkills replaces the spreadsheet. The Skills API is out of beta, so no `anthropic-beta` header is sent.